**Q: We pushed a bad release of one of our company plugins and members are already getting it. Can I switch everyone back to an older one through the API?**

Yes. The Plugins API has an Update Plugin endpoint, `POST /v1/organizations/plugins/{plugin_id}`, that chooses which stored version of an organization-owned Plugin members are served. Rolling back to an earlier version is a typical use.

Be aware that the call also pins the served version: once you make it, later uploads through the Plugins API are stored without becoming the served version. There is currently no way to remove that pin, through the API or in claude.ai. The Plugins API is limited to Claude Enterprise organizations and excludes those with HIPAA readiness enabled.